**I'm new to Claude Cowork and setting it up to write on-brand campaign copy. How does it get at the tools my team already uses, and who decides what it can touch?**

Claude reaches your tools through connectors. A connector is what you add so that Claude can use a given tool, and you add one for each tool you want Claude to use. If you want it working with three tools, that means three connectors.

You decide what it can touch: permissions and access are under your control. Connecting tools is a setup step in the on-brand content workflow because Claude is more powerful when it works directly with your systems. The step sits alongside setting a working folder for your brief and brand guidelines.